**Q: Size limits on Claude Managed Agents memory stores?**

There are two. A memory store (beta) is the collection of text documents that an agent carries across sessions, and each document in it is called a memory. A single memory can be at most 100 kB, which is roughly 25k tokens. A single store can hold at most 10,000 memories.

The recommended layout is many small, focused files rather than a few large ones. For example, keep formatting standards, user preferences, and project conventions at separate paths instead of merging them into one document.